Teams that already use the AWS SDK for Python (Boto3) set the API version themselves when they call Claude on Amazon Bedrock: `"anthropic_version": "bedrock-2023-05-31"` goes in the JSON body, and the Anthropic SDK's default of `2026-10-21` doesn't apply. The body is sent through a `bedrock-runtime` client with `invoke_model`.

```python
import boto3
import json

bedrock = boto3.client(service_name="bedrock-runtime")
response = bedrock.invoke_model(
    body=json.dumps(
        {
            "max_tokens": 256,
            "messages": [{"role": "user", "content": "Hello, world"}],
            "anthropic_version": "bedrock-2023-05-31",
        }
    ),
    modelId="global.anthropic.claude-opus-5-6",
)
print(json.loads(response.get("body").read()).get("content"))
```

Before running it, confirm that you satisfy the data retention requirement that applies to Covered Models such as Claude Opus 5.6.